**Why locking cloud containment requires your own infrastructure**

Developers using Anthropic-hosted cloud environments for Claude Code remain free to create personal environments and choose their own settings. For that reason, an organization that needs containment no developer can alter must run Claude Code on infrastructure it operates, according to Anthropic's November 23, 2026 guide to securing coding agents. If a common starting point is enough, the guide's baseline applies: Owners go to the Cloud environments page, build environments whose settings members can't change, and select one as the default for the organization. Those are called shared environments.